Signing in to the console, the browser interface of a self-hosted Claude Managed Agents server, goes through single sign-on. The Docker Compose quickstart treats the console as an optional step, and the release includes a mock sign-in provider so that you can try it. The provider needs port 8080 on your machine to be free. It hands an administrator's token to anyone who reaches it, so use it with throwaway data only.